**Troubleshooting: 400 error after disabling inline agents in Claude Managed Agents**

*Applies to:* Claude Managed Agents (beta), `multiagent` block of type `multiagent_20261001` (not available on Amazon Bedrock).

*Symptom:* Creating or updating an agent fails with a 400 error after you set `inline_agents` to `{"type": "disabled"}`.

*Background:* Inline agents are unsaved agents that the session's agent or a workflow defines as it hands out work. They are on by default for `subagents` (direct delegation) and for `workflows` (background programs that run many agents). Disabling them, in one setting or both, limits that setting to the agents that you list.

*Cause:* A setting whose inline agents are off must have at least one entry in its own `predefined_agents` list. Both lists begin empty.

*Checks:*

- Look at each setting separately. Entries in `subagents.predefined_agents` are not copied to `workflows.predefined_agents`, so filling only the first list does not satisfy a `workflows` setting that has inline agents disabled.
- For an update, consider the final state. The server evaluates the settings as they stand once the update is applied.

*Fix:* Put an agent in the list of every setting where inline agents are disabled. This configuration does so for both:

```json
{
  "multiagent": {
    "type": "multiagent_20261001",
    "subagents": {
      "type": "enabled",
      "inline_agents": { "type": "disabled" },
      "predefined_agents": ["agent_01J8XkN5uT3vHpLqRfWdY2", { "type": "self" }]
    },
    "workflows": {
      "type": "enabled",
      "inline_agents": { "type": "disabled" },
      "predefined_agents": [
        { "type": "agent", "id": "agent_01Lm4cV8yQ2tNs7XbKdR5h", "version": 2 }
      ]
    }
  }
}
```

The resulting agent can delegate to one saved agent and to copies of itself, and its workflows can use version 2 of a different agent.